Web search and web fetch, enabled together in a Claude Messages API request, let a model such as `claude-opus-5-6` read a page that the user names but does not link. Web search locates the page, and web fetch then retrieves that search result. For the prompt "read the README from the anthropics/anthropic-sdk-python repository", the search step supplies the address. Web fetch can only retrieve URLs that already appeared in the conversation context, and URLs from earlier web search results are an allowed source by default.